**Delete the stored CA** is an irreversible step in replacing the setup-created certificate authority (CA) of a Claude Enterprise MCP tunnel. On Helm, for an install named `mcp-tunnel`:

```bash
kubectl -n mcp-tunnel patch secret mcp-tunnel \
  -p '{"data":{"ca.crt":null,"ca.key":null,"ca-pending.crt":null,"ca-pending.key":null}}'
```

On Docker Compose, from the deployment directory:

```bash
sudo rm data/ca.crt data/ca.key
```

Run setup immediately afterward, because the server certificate can't be renewed until setup passes.